Checking that a PDF skill stays idle on "Write a fibonacci function" proves nothing, because the prompt is plainly unrelated. A useful negative case is tricky: it overlaps with the skill in keywords or concepts yet calls for something else. It might come from a neighboring domain, be worded ambiguously enough to fool naive keyword matching, or touch the skill's work in a setting better served by another tool. Anthropic's skill-creator skill, in the claude-plugins-official repository on GitHub, calls such prompts near-misses and ranks them as the most valuable should-not-trigger queries when optimizing a skill's description.